Gate 3, at step 8 of the `rfq-to-quote` skill in Anthropic's Claude for Manufacturing plugin, is where the estimator confirms the design. They review the model, the tolerance reading, the datum assumptions (each `inferred` datum by name), the operation list and the open questions the model raised. All lines stop here, repeat parts included. A line without a model, because it is a repeat part, has a current routing or lacks Fusion, is shown the operation list it would be priced from plus the tolerance reading. For a part named only by number, the estimator sees which revision its routing is for and that no drawing was read.